A property manager's tenant-help bot has been pinned to Claude Sonnet 4.6 since launch. Chats about one repair can drag on for weeks, so the developer wants old messages summarized without custom code. The bot is deployed on both Microsoft Foundry variants and on Claude Models on Google Cloud (Google managed).

Threshold compaction, a Messages API beta, writes that summary when input tokens reach a threshold. Claude Sonnet 4.6 supports it on Microsoft Foundry (hosted on Anthropic) and on the Google-managed offering, but it is not among the supported models on Microsoft Foundry (hosted on Azure).

Claude Sonnet 5.6, Claude Sonnet 5.5 and Claude Sonnet 5 support the feature on all three platforms. Repinning to one of them covers every deployment, with a `compact_20260112` edit in `context_management.edits` and the beta header `compact-2026-01-12`.